**My understanding is that TestDino separates changes to a manual run itself from changes to the cases inside it, with different tools for each. Have I got that right?**

Yes. The testdino-manual-runs skill, part of the TestDino plugin, sends run-level metadata changes to two tools: `create_manual_run` and `update_manual_run`. A request like "create a manual run for sprint MS-12" is a run-level action and belongs there.

Case-level work goes through a different tool, `update_run_test_case`, which assigns a case, changes its result or updates its elapsed time. One format rule applies when writing run metadata: in create and update payloads, the `tags` and `linkedIssues` fields must be JSON arrays.